**EFS ZDR in the feature eligibility tables**

Enterprise Frontier Safeguards zero data retention (EFS ZDR), which is in beta, comes with three conditions for reading the Claude API feature eligibility tables. The tables cover `api.anthropic.com` only for this arrangement. The phrase "not stored" means not stored by Anthropic, because Sealed Safety Data goes to the customer's own storage. Finally, EFS ZDR applies once the organization's setup takes effect.